**Questions and answers about what Belvo MCP can read and do**

*What is Belvo MCP for?*
It is a connector, listed in the Claude marketplace, through which Claude can use a person's own financial information. Belvo's listing says that it helps users see more clearly where they stand, understand patterns they might miss on their own, and think through decisions with answers based on their real numbers.

*Can it pay a bill or transfer funds?*
No, according to Belvo. The listing states that Belvo never moves money or changes a user's accounts. It reads the user's data, and it can refresh their connections.

*Which tools carry the open finance label?*
Six tools begin with `open_finance_`. Five are list tools whose names refer to accounts, bills, investments, owners and transactions: `open_finance_list_accounts`, `open_finance_list_bills`, `open_finance_list_investments`, `open_finance_list_owners` and `open_finance_list_transactions`. The sixth is `open_finance_search_transactions`, which makes transactions the one subject in this family with both a list tool and a search tool.

*Which tools are the fiscal ones?*
The fiscal family also has six members. Four have `tax` in their names: `fiscal_list_tax_compliance_status`, `fiscal_list_tax_retentions`, `fiscal_list_tax_returns` and `fiscal_list_tax_status`. The other two are `fiscal_list_financial_statements` and `fiscal_list_invoices`.

*Are the two status tools the same?*
They are separate entries. Belvo MCP includes both `fiscal_list_tax_status` and `fiscal_list_tax_compliance_status`, and the second name adds the word `compliance`.